An External Storage, in Anthropic's Admin API, is Anthropic's record of a customer's bucket. It is not the bucket itself, which lives in the customer's own cloud account. The term belongs to customer-owned storage, a feature of the Enterprise Frontier Safeguards (EFS) beta in which an Amazon S3 bucket can be registered, checked, and attached through the Admin API.